**Q: Our vendor's draft says liability is capped at 12 months of fees. Why does the claude-for-legal SaaS review care what kind of damages that covers?**

The same headline number can describe very different deals. The saas-msa-review skill in Anthropic's claude-for-legal repository tells Claude to check whether a SaaS liability cap applies to all liability or only to direct damages. A 12-month cap on direct damages that leaves consequential damages uncapped is, in the skill's words, "a completely different position than a 12-month aggregate cap." For that reason Claude is told to state both treatments explicitly in the review: how direct damages are handled and how indirect or consequential damages are handled.